# Review questions: AWS networking, credentials and administration for Claude Platform on AWS

Claude Platform on AWS is the Anthropic-operated Claude API, with AWS providing authentication, IAM-based access control and billing.

**What must be created to reach the platform from a VPC through AWS PrivateLink?**
An interface VPC endpoint is needed, placed in the AWS region of the workspace. The service name pattern is `com.amazonaws.{region}.aws-external-anthropic`, which gives `com.amazonaws.us-east-2.aws-external-anthropic` for `us-east-2`.

**Does application code switch to that service name afterward?**
It does not. The base URL hostname, `aws-external-anthropic.{region}.api.aws`, is a separate string and serves as the private DNS name. Provided private DNS is enabled on the interface endpoint, it resolves to that endpoint within the VPC, and SDK and cURL requests keep their base URL.

**One cURL script uses SSO credentials and another uses a long-term IAM user's credentials. Which sends `x-amz-security-token`?**
Only the SSO script sends it, because the header belongs with temporary credentials such as IAM roles, SSO and STS. The long-term script omits it. SDK clients decide automatically according to the credential source.

**A customer-managed encryption key (CMEK) in AWS KMS has a faulty key policy. When does the fault appear?**
It appears when the key is attached to a workspace, not when it is registered. Attaching performs an encrypt/decrypt round that validates the key implicitly, and no separate validation step exists. Both registration and attachment happen in the Claude Console or through the external key endpoints, which IAM actions authorize.

**Who can turn on the Compliance API, and what follows?**
Someone holding the Admin role and the `UpdateComplianceSettings` IAM action enables it in the Claude Console. From then on, AWS credentials work for reading its Activity Feed and for using the Safety Cases API, a beta feature.